The developer who maintains a court system's filing helpers fixed a typo in a slash command and committed it last week. Clerks using Claude Desktop still see the old text, and the administrator expected the fix to arrive on its own.

In Claude for Government, a plugin stays at the version that was last uploaded, so the fix reaches clerks only after a new upload. The administrator's steps in the admin portal are:

1. Go to **Settings > Config**.
2. Open the **Plugins** card.
3. Click **Add plugins**.
4. Upload the new version's archive.

The manifest `name` must match the plugin already added for the upload to replace it. The upload should also carry a new `version`, so that older Claude Desktop versions pick it up. Members who have the plugin receive the new version automatically.